Lena wrote a Specification Enhancement Proposal (SEP) for the Model Context Protocol (MCP) and wants to know when it will be reviewed and when the release stops taking changes. She has been guessing from scattered threads. The person who coordinates these dates is the primary release manager, whose work covers six things: the release calendar, scheduling of SEP reviews, the soft and hard freezes, SDK readiness, publication of the release, and release communications.

A secondary release manager works alongside the primary. That person helps keep up the SEP review queue and the handoff notes while getting ready to lead the next release cycle. The names of the current release managers appear in the maintainer roster, `MAINTAINERS.md`, in the `modelcontextprotocol/modelcontextprotocol` repository on GitHub.